You submitted a Linked billing app in the Claude Platform OAuth beta and then noticed a typo in its name. Fix it on the **Appearance** tab and click **Save changes**; the edited app replaces what Anthropic is reviewing. The Claude Console asks for no confirmation and keeps the same status. Homepage and redirect URI edits save the same way, while a logo saves the moment you upload or remove it. This behavior covers three statuses: **In review** (including a live app with a change under review), **Testing**, and **Not approved**.